# How to change connector tool loading in a Claude chat that is already under way

Connectors link Claude to outside services, and their tools are the actions Claude can take there. You don't have to start a new chat to change when Claude loads these tools. An open chat has its own control, called **Tool access**.

1. Select **+** in the message box of the chat.
2. Look for **Tool access**. It appears under **Connectors** or under **Plugins > Connectors**.
3. Select one of the two options.

The labels here differ from those in the **Connectors in new chats** menu, the setting found under **Settings > Capabilities** on claude.ai and in the Claude desktop app:

| Name under **Tool access** | Name under **Connectors in new chats** |
|---|---|
| **Load tools when needed** | **Only when a chat needs them** |
| **Tools already loaded** | **At the start of every chat** |

Pick **Load tools when needed** if you want more of the chat kept for messages and files. Claude then searches for a tool once your request calls for one, so it may take an extra step first.

Pick **Tools already loaded** if you'd like Claude to skip that search where it can. It does so only in some chats and keeps searching for a connector's tools in others, and the loaded tools leave your messages and files less room.

Your selection can reach beyond the chat where you made it. It applies to that chat, and if the chat is outside a project, it also becomes your **Connectors in new chats** setting. A selection made inside a project can change that setting as well.